**Salvaging parts of a short-lived artifact**

An artifact is anything Claude makes for a user, such as a document, a dashboard, a prototype or a small interactive tool. In "How the Claude Code team uses Artifacts" (December 16, 2026), Kevin Martin calls an artifact *ephemeral* when it is useful for a short time and nobody maintains it. Meeting briefs, review briefs and mockups belong to this group. Their job ends once someone has acted on them.

Discarding such an artifact does not have to mean losing everything in it. Martin's advice reads: "Before you let an ephemeral artifact go, check whether the prompt or the layout are worth keeping." He supports it with two cases.

The first concerns an engineer on the team who was about to build something with many open design choices. The engineer had Claude lay out every design decision on a single artifact, and that artifact's work was finished once the choices were made. The format outlived it, because the engineer kept it as a skill that can be rerun.

The second concerns a user researcher, who built an artifact for exploring free-text survey answers. It began as a snapshot. Its topic list and filters proved worth keeping, and the next day they moved into the team's permanent research tool.

The saved pieces went to different places. The design-decisions format became a skill, while the survey explorer's topic list and filters became part of a lasting team tool. In each case the artifact had a limited shelf life, and part of it was kept for later use.